**Q: My Managed Agents agent runs a script in its `limited` sandbox that calls the Claude API, then uses the answer for its next step. If the call has to leave the sandbox, how does the agent still get the result?**

Turn the call into a custom tool. In Claude Managed Agents (beta), a custom tool is the replacement for a Claude API call whose result the agent needs while the session is running. Your application runs the tool, so the API request comes from your side and not from code in the sandbox. Two qualities matter in the design: keep the tool narrow, and have your application check the tool's input. Don't solve it by handing the script a key from the session's organization, since the agent's tool settings, approvals and budget would not apply to such calls.